**Four skill domains of the CockroachDB plugin for Claude Code, compared**

The CockroachDB plugin for Claude Code comes with 22+ structured skills, organized across 9 operational domains. Its marketplace listing names four of those domains and gives the topics that each one covers.

| Domain | Topics covered |
|---|---|
| Onboarding and migrations | MOLT fetch, replicator and verify |
| Observability and diagnostics | Range distribution analysis, statement and transaction fingerprint profiling, live SQL activity triage |
| Operations and lifecycle | Cluster provisioning, maintenance, upgrades, health reviews |
| Security and governance | Audit logging, TLS certificates, SSO/SCIM, CMEK encryption, compliance documentation |

The domains differ in what they are about. Onboarding and migrations is defined by MOLT, with fetch, replicator and verify as its three named items. Observability and diagnostics looks at what is happening in a cluster: how ranges are distributed, how statement and transaction fingerprints profile, and what live SQL activity needs triage. Operations and lifecycle deals with the cluster itself, from provisioning through maintenance and upgrades to reviews of its health.

Security and governance has the longest list of named topics, with five. SSO stands for single sign-on and CMEK for customer-managed encryption keys, and these sit beside SCIM, audit logging, TLS certificates and compliance documentation.

One boundary is useful to remember. Health reviews belong to operations and lifecycle in this plugin, while live SQL activity triage belongs to observability and diagnostics.